**How to Start Delegating Work with Meridian Connector for Xero**

Meridian Connector for Xero, listed in the Claude plugin marketplace, lets an accounting team pass client accounting and production work to Meridian Starter from Claude or Cowork. These steps follow the listing's description of how a firm uses it.

1. **Connect clients.** The firm connects the clients that it authorizes.
2. **Set ledger access.** For each client, the firm chooses either read-only or read-write ledger access. The choice is made client by client.
3. **Work from the team's AI tool.** Staff delegate from the tool they use, and the listing names Claude and Cowork.
4. **Pick the work.** The listing's examples are month-end close, books review, new client onboarding and weekly accounts payable. A firm can also build a checklist, a reusable version of one of its procedures, for any of the other deliverables it produces.
5. **Review.** The team goes over the results and any items that need its judgment.

Among the tools that the connector lists are seven for invoices, credit notes and payments:

- Invoices: `create-invoice`, `approve-invoice`, `download-invoice-pdf`
- Credit notes: `create-credit-note`, `approve-credit-note`, `allocate-credit-note`
- Payments: `create-payment`

Creating and approving appear as separate tools for both invoices and credit notes. Of these seven, one is an allocation tool, for credit notes, and one is a PDF download, for invoices.